**My Claude Approvals seat says `from: [humans, "!pr/authors"]`. So our CI account can't approve, and nobody who pushed code can either. Correct?**

Both halves have exceptions. The `from` list says who can fill a seat, and `humans` can still be filled by a machine user, a user account that a script or an agent drives. If your CI account is one, keep it out by adding its login as an exclusion:

```yaml
seats: [{ count: 1, from: [humans, "!pr/authors", "!acme-ci"] }]
```

Replace `acme-ci` with the account's login.

As for `"!pr/authors"`, it excludes the pull request's known authors. On a pull request from a fork, Approvals can miss who pushed, so the exclusion may not cover everyone who pushed to it.